**Decision guide: built-in dream, direct edit or custom workflow**

A memory store in Claude Managed Agents holds what agents write down as they work. When a store needs improving, the right tool depends on the kind of change.

*The store has degraded over many sessions.* Agents write locally and incrementally, so duplicates, contradictions and outdated entries pile up. Run a dream, a research preview feature on the Claude API. It reads the store together with past session transcripts and produces a reorganized store in which repeats are merged, stale or contradicted entries carry the latest value, and new insights appear.

*The cleanup should lean in a certain direction.* Add the optional `instructions` field to the dream. It applies throughout the pipeline and influences which material is read closely, what gets merged or dropped, and how the output store is structured. Good uses are broad: naming a focus area, marking content to keep unchanged, or setting conventions for the whole store.

*One particular memory needs correcting.* Leave this out of `instructions`. The dreaming pipeline synthesizes from its inputs and does not act as a text editor, so an order like "fix the count in section Z" generally changes nothing. Edit the individual memory in the dream's output store with the Memory Stores API.

*The process itself needs to be yours.* Build a custom dream with prompts and models of your choosing. You then decide when it runs, which transcripts it reads and what it does with them. The Claude Cookbook recipe "Dreaming with a dynamic workflow" demonstrates this approach.